**What is Claude Science? I saw the name and can't tell whether it's a new model.**

Claude Science is a feature, currently in beta, that adds tools for scientific research to Claude. With it, Claude can write and run analysis code, search scientific databases, and connect to remote compute, and each result is saved with a record of how it was made.

You can use it at claude.ai/science. It is rolling out on the Pro, Max, Ultra, Team, and Enterprise plans. On Team and Enterprise, an Owner or Primary Owner has to turn it on in Organization settings > Claude Science before members can use it.